A router or fallback that moves conversations between models needs checking when Claude Fable 5.2 joins the system. Most models can't read the thinking blocks (the blocks carrying the model's reasoning) that Claude Fable 5.2 produces, so only some switches preserve that reasoning. A switch back to Claude Fable 5.1, for instance, drops the blocks and raises no error. Check each switch the system can make to see whether it keeps the reasoning.